Marco's flight-search prototype declares every argument Claude passes to his Ruby search function as text. He then converts "2" to a number, "349.50" to a price and "yes" to true by hand, and he checks separately that airport codes are long enough.

The Anthropic Ruby SDK offers four basic field types for `Anthropic::BaseModel`, the class that defines input schemas for tools and structured outputs. `String` holds text and takes optional validation such as `min_length: 3`. `Integer` is for whole numbers and `Float` for decimal numbers. True/false values use `Anthropic::Boolean`, written with the `Anthropic::` prefix. Marco can give each argument its real type:

```ruby
class SearchInput < Anthropic::BaseModel
  required :code, String, min_length: 3, doc: "Airport code (e.g., JFK)"
  optional :max_stops, Integer, nil?: true
  required :price, Float, doc: "Price in USD"
  optional :flexible_dates, Anthropic::Boolean
end
```